**Can I hand a Claude Managed Agents session a screenshot or a document, or is it text only? And is a goal just another message?**

It isn't limited to text. The `user.message` event in Claude Managed Agents (beta) accepts text, image, or document content, so a screenshot or a document travels in the same event type as a typed instruction.

A goal has its own event. To define an outcome for the agent to work toward, send `user.define_outcome`. Both are user events, meaning events that your client sends into the session. When the agent replies, the response reaches you as content blocks in an `agent.message` event.